`cmek` and `storage` are the two body parameters of the Claude API's beta Update Google-Managed Project Data Controls endpoint. `cmek` is the customer-managed encryption key control, and `storage` is the customer-owned storage control. Each is optional, and a request sends one of them or both. Whichever is omitted stays unchanged. This body turns both controls off in a single request:

```json
{
  "cmek": { "type": "disabled" },
  "storage": { "type": "disabled" }
}
```